**Code review: the system prompt of a release-notes bot on Claude Opus 5.6**

The bot posts updates to a team channel through a messaging tool, and the channel rejects posts over 500 characters. The pull request moves the bot to Claude Opus 5.6 on the Claude API and carries this line over from the old system prompt:

```text
Drop articles and grammar wherever it saves space.
```

*Comment 1: delete that line.* Readers say the posts are hard to follow, and an outdated style rule that trades grammar for brevity is the thing to remove. Anthropic's tests found that Claude Opus 5.6 wrote more naturally, and was easier to read, once such rules were gone.

*Comment 2: handle the cap directly.* Claude Opus 5.6 can slightly overshoot a word or character count. Our cap is strict, which is the only case where extra text is warranted. Tell the model to target roughly 70% of a maximum, but to stay just under it when editing the user's own text or writing for a form or application. Say that a limit given with one request covers that reply alone, that a conversation-wide limit holds until the user asks for something longer, and that safety information outranks the limit. In Anthropic's testing, nearly all replies then fit, most about 20 percent under. Overruns for safety information remain possible.

*Comment 3: fix the split lists.* Bullets that end in a quote or code block sometimes break apart because Claude Opus 5.6 leaves the block unindented. Anthropic saw this most when the model wrote messages through a tool, as this bot does. This sentence stopped the splitting in testing:

```text
When a quote or code block belongs to a bullet, indent it under that bullet so the list stays one list.
```

Roll the edits out to new conversations only, since changing a system prompt mid-conversation can return a 400 error.